Splice's listing on the Claude marketplace names five tools for the Splice MCP Server, which gives music creators access to Splice's catalog of royalty-free samples. They appear in this order:

```
describe_a_sound
create_stack
prompt_to_stack
share_stack
download_asset
```

Three of the five identifiers contain the word "stack," the term Splice uses for a set of complementary sounds.